A team choosing a Claude model for faster output has five candidates, and they are not all on equal terms. Claude Opus 5 (`claude-opus-5`) offers the faster speed as a research preview. Claude Opus 5.6 (`claude-opus-5-6`) offers it on Claude Models on Google Cloud, in both the Anthropic managed and Google managed variants. Claude Opus 5.5 (`claude-opus-5-5`), Claude Mythos 5.2 (`claude-mythos-5-2`), and Claude Fable 5.2 (`claude-fable-5-2`) have it available. These five are the models that support fast mode on Claude Platform.